Narrowing a file list to one session of Claude Managed Agents (beta) calls for two values: which session is meant, and the beta for managed agents. Both travel in the params struct of the Anthropic Go SDK call, after the context. The session ID fills `ScopeID`, the constant `anthropic.AnthropicBetaManagedAgents2026_04_01` fills `Betas`, and the method that accepts this `anthropic.BetaFileListParams` is `client.Beta.Files.ListAutoPaging`.

```go
files := client.Beta.Files.ListAutoPaging(ctx, anthropic.BetaFileListParams{
    ScopeID: anthropic.String(session.ID),
    Betas:   []anthropic.AnthropicBeta{anthropic.AnthropicBetaManagedAgents2026_04_01},
})
for files.Next() {
    fmt.Println(files.Current().ID)
}
if err := files.Err(); err != nil {
    panic(err)
}
```